**Risk detection troubleshooting for self-hosted Claude Managed Agents**

Risk detection troubleshooting helps you fix problems with risk detection, the feature that has Claude review agent sessions on a self-hosted Claude Managed Agents server every day. It covers two problems: a check that didn't run and an email that didn't arrive. A check is the review in which the server sends each new or changed session, along with the agent's setup, to Claude and gets findings back. The email is the alert sent when a daily check finds new high-risk sessions or pauses an agent, and it requires a mail server connected to your server.